**My eval's answer looks right, but how do I check that my Claude Code skill produced it and Claude didn't just manage alone?**

Add a `tool_used` grader, a check on whether a given tool was called. In the case directory, create `graders/skill-fired.md`:

```markdown
---
type: tool_used
tool: Skill
input_match: '"skill"\s*:\s*"(?:[\w-]+:)?your-skill-name"'
---
```

Replace `your-skill-name` with the skill's directory name under `skills/`, which is the name Claude invokes it by. The grader passes when Claude invoked that skill at least once during the run. An invocation by the namespaced `plugin-name:skill-name` form also counts.

Run it with `claude plugin eval .` from the plugin root, using Claude Code v2.1.269 or later.